`"type": "text"` inside `source` marks a Claude API `document` block as inline plain text. The `media_type` is `text/plain`, the text itself goes in `data`, and `citations` is enabled on the block. The optional `title` and `context` fields sit beside `source`, and Claude doesn't cite from `context`.

```json
{
  "type": "document",
  "source": {
    "type": "text",
    "media_type": "text/plain",
    "data": "Plain text content..."
  },
  "title": "Document Title",
  "context": "Context about the document that will not be cited from",
  "citations": { "enabled": true }
}
```